`user_profile_required` is an HTTP 400 error code from the Claude Messages API (`POST /v1/messages`). It is returned when a request sets `billing_policy.bill_to` to `"user_profile"` but names no user profile. To fix it, name the profile to bill in the `anthropic-user-profile-id` header, which holds the user profile ID that the request is attributed to.